A localization team translates interface strings with the Claude API from its pipelines, on two branches only: `main` and `release`. A plain exact-value check can name just one branch.

A Workload Identity Federation (WIF) rule's `condition` handles this. It is a Common Expression Language (CEL) expression that must evaluate to `true` for the JWT to be accepted. Its single variable, `claims`, holds the full decoded claim set, with nested objects as nested maps:

```text
claims.sub.startsWith("repo:acme-corp/") && claims.ref in ["refs/heads/main", "refs/heads/release"]
```

CEL conditions are security boundaries: an expression that is true for more inputs than intended grants broader access than intended. Dropping the slash after `acme-corp` would also admit a subject starting `repo:acme-corp-sandbox/`. Prefer the static matchers when they can express the constraint. For `main` alone, `subject_prefix` plus a `claims` entry for `ref` is enough.